Event 1000 and Event 1002 are the two entries to look for in the Windows Event Viewer Application log after an Office problem during a Claude for M365 session. Event 1000 marks a crash, and it names the faulting module. Event 1002 marks a hang. An admin finds them under Windows Logs, Application, among events from the Office app near the time of the problem. The log is available on Windows only.